**When a feature's own retention policy takes over**

Batch processing on `/v1/messages/batches` has 29-day retention, and a Legacy ZDR (legacy zero data retention) arrangement does not change that for data sent through it. The same logic covers other ineligible Claude API features under Legacy ZDR and under Enterprise Frontier Safeguards ZDR (EFS ZDR, beta): their data is outside the arrangement, and blocking by the API cannot be assumed. Exceptions appear in a feature's Details entry; under EFS ZDR, for example, the Batch API refuses new batches for some organizations. Features in this class are rated "No" in the feature eligibility tables.